The owner of a commercial printing shop has had enough of reports that show a colored warning and explain nothing. The growth-pulse skill in Anthropic's small-business plugin addresses this in its thresholds file, which holds green, yellow and red status cutoffs. The file states: "Thresholds set the status color. They do not write the finding." The cutoffs are for deciding what deserves attention, and the next step is to go look at why.

An illustrative example in the file shows the difference. "Win rate is yellow" is not useful. "Win rate fell to 14% from 22%, and the drop is entirely in leads from the trade show list" is. The useful version gives the size of the drop and traces it to a specific lead source, which is the explanation the print shop owner was missing.